**Who ranks the search results?**

A retailer's ranking engine carries years of tuning and draws on signals that a model never sees, so results from a `search_products` call should reach a commerce agent already ranked. The agent then judges which results fit the user's goal, how many to display and in what form. The same division applies to the cart, profile store, inventory system, promotion and campaign engines and sales analytics: tools call them instead of rebuilding them. Ali Shazal and Matthew Koen give this advice in Anthropic's September 2, 2026 article "A guide to the anatomy of effective commerce agents."